To have the Claude API drop an agent's old tool output on the server, without client code that walks the message list, a request needs two things. The first is the beta name `context-management-2025-06-27`, passed in Python as `betas=["context-management-2025-06-27"]`. The second is an entry in the `edits` array of the `context_management` parameter whose `type` names the operation. For tool-result clearing, which swaps older tool results for placeholders while leaving the record of each call, that type is `clear_tool_uses_20250919`.